Built into an agent harness (the software scaffolding placed around a model) are assumptions about what Claude cannot do alone, and Anthropic argued in April 2026 that these go stale and deserve testing as Claude gains capability. Its harness design article tied the problem to how such systems come about: researchers set conditions that direct growth, yet the resulting structure or capabilities are not always predictable. The idea that generative AI systems like Claude are grown more than built was credited to Anthropic co-founder Chris Olah.